An engineer maintains a Mac app that a sales team uses for embedded Zoom calls. He is writing the code that runs when a call window closes, and he is also planning the next update.

The Zoom plugin's Meeting SDK macOS runbook, in the partner-built Claude plugin within `anthropics/knowledge-work-plugins`, covers both tasks under "Confirm Cleanup + Upgrade Posture". For cleanup, the app should leave the meeting and release SDK resources cleanly. It should also remove listeners and subscriptions, the hooks that receive SDK events, during component or app teardown.

For upgrades, the runbook says to re-check the quarterly version enforcement windows before release updates. The engineer adds leave, release and listener removal to his teardown path and puts the version window check on his release checklist.